Replacing an entire legacy visual regression testing infrastructure took "hours, not weeks," according to Staff Engineer Nicolas Klarman, describing an early use of Claude Code at the healthcare company Doctolib. Anthropic's case study also lists workflows that had been running there for over a year: automated Claude reviews on the main infrastructure repository, and a scheduled job that refreshes technical documentation with each code change. Such workflows are the base on which Doctolib's remote agents build.